**Delegating to AI responsibly**

Assigning creative work to AI raises the question of how to do it responsibly. Claude Academy's AI Fluency for Creative Work course answers with three checks to work through, one for Creation, one for Transparency and one for Deployment. They are called Creation Diligence, Transparency Diligence and Deployment Diligence, and the collective name for the three is Diligence.